**Q: Claude used to ask before reading from Slack or Microsoft 365, and now it just does it. How do I bring the prompt back? (Admin, third-party deployment of Claude Desktop.)**

Claude Desktop v20.3155.1 (2026-12-24) changed this for third-party (3P) deployments. Read-only tools of Microsoft 365 and some other known connectors, such as Slack and Linear, began to run without asking in chats and tasks.

You have a precise fix and a broad one. For a specific tool, set it to `ask` in `toolPolicy`. To have Claude ask for all of them, use:

```
mcpPersistentAlwaysAllowEnabled: false
```

The broad option has a side effect: it also ends saved approvals. If people rely on approvals that they saved, the per-tool `toolPolicy` route avoids that loss.